Developers who wanted a short account of recent Claude Code changes were offered one on May 6, 2026, in San Francisco. Anthropic billed the talk as a twenty-minute summary with three parts: what had shipped, why the company built it, and how to get started. It was scheduled between 10:30AM and 11:00AM, and Anthropic's Dickson Tsai presented it. The talk was titled "What's new in Claude Code" and belonged to the program of Anthropic's developer conference, Code w/ Claude 2026 San Francisco.